The `toBuilder()` method, available on most request and response classes of the Anthropic Java SDK for the Claude API, turns a finished object back into a builder. These objects are immutable and offer no setters, so a variation is produced by adjusting that builder and calling `build()` again:

```java
MessageCreateParams modified = params.toBuilder()
    .maxTokens(2048L)
    .build();
```

Here `params` is a `MessageCreateParams` built earlier. Whatever happens to the builder afterward, `params` holds on to its original values. Unions and enum-like classes are the exception, since they have no builder and no `toBuilder()`.